An operations analyst is compiling an inventory of her company's Claude Managed Agents environments and wants each one's identifier, age and archive status. The `anthropic_beta_environment` resource in the Anthropic Terraform provider (public beta) exposes four read-only string attributes that cover this:

- `id`: the environment identifier, for example 'env_...'
- `created_at`: RFC 3339 timestamp of when the environment was created
- `updated_at`: RFC 3339 timestamp of when the environment was last updated
- `archived_at`: RFC 3339 timestamp of when the environment was archived

For archive status she looks at `archived_at`, which is null if the environment is not archived. All four are read-only, so she reads them from the resource and does not set them in the configuration.